A procurement portal built on Claude Platform lets its paying manufacturers invite suppliers in as guests. One guest supplier, which has signed nothing with the portal company, turns up on Anthropic's roster of qualifying companies. A developer wonders whether that match is enough to stop retaining the supplier's data.

It isn't. For zero data retention (ZDR) on the models that the eligibility check covers, a platform's customer (an "end customer") can qualify in two ways: by appearing on Anthropic's eligibility list, or by meeting criteria that Anthropic approved in writing. Both routes also require a direct agreement between the end customer and the platform.

The supplier satisfies the list condition but lacks the agreement, so it isn't eligible. A platform must not start serving anyone outside those two groups with ZDR, and on the covered models the ineligible get standard data retention.